**Tracing a Claude Code safety_event back to its command**

*Q: I have a `claude_code.safety_event` record and can't find the command in it. Does this event contain no paths or names whatsoever?*

Only partly true. On Claude Code v2.1.307 through v2.1.311, the event's own attributes omit command text, file paths, host names, and MCP server and tool names. The record still carries the standard attributes that every event has, and those can include `workspace.host_paths` and the repository attributes.

To see the command or MCP tool, set `OTEL_LOG_TOOL_DETAILS=1`, find the `tool_decision` event with the same `tool_use_id`, and read its `tool_parameters`. Claude Code v2.1.312 and later don't send `safety_event` at all.